**Returning a component from an email agent action**

When an action in the Claude Agent SDK email agent demo finishes, it reports a boolean `success` and a string `message`; both are mandatory. It may add `data`, a list of `suggestedActions` typed `ActionInstance[]`, or a boolean `refreshInbox`. An undated design proposal adds a way to hand back instances of the React components that render stored UI state in chat, using this optional TypeScript field:

```typescript
components?: ComponentInstance[];
```

That field is the only one the proposal marks as new on the result interface, which is named `ActionResult`.